**I run on-demand Claude Code runners through the orchestrator. Can I set the proxy auth flag once on the orchestrator and let the runners inherit it?**

That won't work. The `self-hosted-runner orchestrator` subcommand accepts neither `--proxy-authorization-command` nor `--proxy-authorization-file`, and it doesn't accept their environment variable forms either. Passing any of them to it is a configuration that's refused at startup.

These flags, which tell a runner where to get the `Proxy-Authorization` header value for an egress proxy, belong on the runners. Pass the one you use to every runner that the orchestrator starts, and keep both the flags and their variables off the orchestrator itself. The flags require Claude Code v2.1.238 or later, and self-hosted environments are in public beta on Team and Enterprise plans.